A dog-training school wants the basic plan of a class-booking assistant built on Claude through Amazon Bedrock. The vendor's larger clients each have their own isolated space and bucket, and the onboarding engineer is about to tell the school that it can't join without the same setup.

The school can join with less. That isolated space is a Bedrock project, which belongs to Enterprise Frontier Safeguards (EFS), the feature that keeps retained prompts and responses in storage the customer controls. A platform can also serve end customers who don't use EFS.

For the school, the engineer creates a user profile, which identifies the end customer to Anthropic, and leaves out the attestation. No project is created. Amazon stores and reviews the school's requests if they are retained. Serving it Claude Fable models or Claude Opus 5.6 also requires the account's retention mode, set per Region with `aws bedrock put-account-data-retention --mode aws_review`.